**Q: A `ref` in my Claude eval data points to `../shared/plot.png`, and another is a symlink. Both are real files on my laptop. Can my page generator inline them?**

Skip both. For a custom hillclimb or eval page, a path that comes out of the data, such as an id or a `ref`, is itself untrusted data. The script may read, inline or link it only when it is a regular file that resolves inside the flow directory, the folder holding the run (such as `.claude/hillclimb/<flow>/`). Four things are ruled out: symlinks, `..`, absolute paths and URLs. Your first path contains `..` and the second is a symlink.

An inputs review page uses a different boundary: there the file must resolve inside the directory that the inputs came from.